**Q: Programmatic tool calling on `bedrock-mantle`: yes or no?**

No. Programmatic tool calling is one of three agent infrastructure features that Claude in Amazon Bedrock doesn't offer on the `bedrock-mantle` endpoint, which serves Claude through the Messages API. The other two are Agent Skills and the MCP connector.

Tool use itself is a different matter and is supported on this endpoint, including the Bash, Browser use, Computer use, Memory, and Text editor tools. The restriction also describes `bedrock-mantle` only. Claude Managed Agents on Amazon Bedrock has its own endpoint and its own list of what is unavailable, so check that list separately if you plan to run agents there.